Who commented on a published Claude artifact, resolved or reopened a thread, or deleted one can be read from the Claude API's compliance activity feed, `GET /v1/compliance/activities`, where the acting user appears as the `actor`. What the comment actually said cannot be read there, because comment text is kept with the artifact and left out of the activity record. These events are reported under the type `claude_artifact_commented`, whose object name is `ClaudeArtifactCommented`.